A site reliability engineer at a digital health startup wants Claude Code and Cowork activity to appear in the dashboards his team already watches. The startup's Claude Enterprise organization has applied the HIPAA configuration, the setting that brings Claude Code (local mode) and Cowork (local mode) under its Business Associate Agreement (BAA) with Anthropic.

OpenTelemetry export sends events to an organization's own monitoring tools, and it stays available under the configuration even though features such as transcript export from Claude Desktop do not. The BAA doesn't cover it, so protected health information must be kept out, and the exported data is the organization's responsibility. One default deserves his attention before he connects anything: Cowork events include session content by default. That content can be left out of the export, so he should decide on content capture first.